A grants specialist re-attaches the same folder of applications and retypes the same instructions every morning. She wants one place to keep them, and she wants to know whether the files would be uploaded to a server and indexed.

A project in Claude Desktop on Claude for Government fits. The project, with its instructions, links, and folder references, is stored in the application data directory on her own device. Files she adds stay on her local disk. There is no service-side project store, and the files are not vectorized or indexed; Claude reads them directly from disk on demand with its file tools.

Content does leave the device once Claude reads it. That content is handled like the rest of the conversation: inference requests pass through the Claude for Government service to the model endpoint, but they are not retained.